**Telling Claude how the tables line up**

An HR data specialist at a hotel group has been comparing spreadsheets by people's names, and two employees called Sam Lee keep tangling her results. Her draft request to Claude says only "compare these files," which leaves the matching method open.

When prompting Claude Cowork for a headcount reconciliation, she should say how to match the records. That means naming the three sources, the HRIS (HR's system of employee records), the headcount plan, and the general ledger (GL), and adding the phrase "by cost center and employee ID." For example:

```
Reconcile March headcount across the Workday roster, the FY26 plan, and payroll in the GL. Match by cost center and employee ID
```

With those words in the prompt, Claude knows exactly how the three tables join.